An online travel magazine needs descriptions for photos that already sit on its website. The developer's script downloads every picture, encodes it and sends it onward, which is a lot of plumbing for files that already have addresses.

The Claude API can take an image by its URL. In the TypeScript SDK, the image block's `source` has `type: "url"` and a `url` field holding the address. A text block with the instruction follows it in the same `content` array.

```typescript
const response = await client.messages.create({
  model: "claude-opus-5-6",
  max_tokens: 16000,
  messages: [
    {
      role: "user",
      content: [
        {
          type: "image",
          source: { type: "url", url: "https://example.com/image.png" },
        },
        { type: "text", text: "Describe this image" },
      ],
    },
  ],
});
```

The download and encoding steps can be deleted from the script, since the request carries just the address.